`retries_exhausted` is a stop reason on an idle Claude Managed Agents (beta) session. It says the agent's turn failed on an error, in one of two ways: the retries ran out, or the error is a kind that can't be retried, such as a billing failure. This idle does not imply that workflow runs (executions of agent-written programs that run many agents) are over, since a run might still be running when it arrives.